**The `elicitation` client capability in MCP 2026-07-28**

`elicitation` is an optional field of `ClientCapabilities` in the Model Context Protocol (MCP) schema, version 2026-07-28. It is present if the client supports elicitation from the server, and its optional sub-fields `form` and `url` name the supported modes. Both form and URL mode are declared like this:

```json
{ "elicitation": { "form": {}, "url": {} } }
```

An empty object implicitly declares form mode only:

```json
{ "elicitation": {} }
```